Files API is the Claude Platform feature for storing a file once and using it in many Claude API requests. An upload places the file in Anthropic's secure storage and returns a unique identifier called a `file_id`. Later requests carry that identifier in place of the file's content, so the same material does not have to be re-uploaded each time. The pattern is described as create-once, use-many-times.